**Letting a model reach external systems over MCP**

When a language model needs to run a database query, make an API call or have a computation performed, it has to interact with a system outside itself. Version 2026-07-28 of the Model Context Protocol (MCP) covers this need by letting servers publish operations that models can invoke. A unique name distinguishes each operation, and accompanying metadata describes its schema. These server-exposed, model-invoked operations are what MCP calls tools.